**Q: I've used Things for years and I plan my day around Today and Upcoming. Am I right that the Claude Desktop extension has separate tools for those, plus Inbox, Someday and so on?**

That's correct. The Things (AppleScript) extension, which connects Claude Desktop to the Things task manager through AppleScript automation, has a separate retrieval tool for each one you mentioned. Its Claude marketplace listing includes `get_today`, `get_upcoming`, `get_inbox` and `get_someday`.

Three more tools belong to the same group: `get_anytime`, `get_logbook` and `get_trash`. That makes seven in all, each following the same naming pattern of `get_` plus a single word. They are part of the extension's full set of 21 tools.